Every quarter a legal ops coordinator named Aisha builds a spreadsheet of firm invoices by hand, and every quarter a few matters turn out to be missing because nobody added them. Any review built on that sheet inherits the gaps.

Claude Cowork avoids the problem by pulling from the matter system directly. With the iManage or NetDocuments connector added, Aisha's outside counsel review covers every matter and invoice, not just the ones that made it into a spreadsheet. She begins her request with "Pull the billing and matter data for this firm from the connected matter system," and Claude takes the data from there before flagging off-pattern entries against her guidelines and listing matters drifting against budget.